Why earlier chats stay visible to Team and Enterprise users

Someone who opens Claude on a Team or Enterprise plan can look back at earlier prompts and conversations. This is possible because the product maintains them for the purpose of showing each user their conversation history. Deleting a chat removes it from what the user sees. That visible history is not the only place data is held on Claude Team and Enterprise plans, since Anthropic's backend systems retain data too.